# Design Note: Three Anthropic Python Clients, Three Tracing Behaviours

A Python service that calls the Claude API from several components does not have to trace all of them the same way. OpenTelemetry records work as spans, and a tracer provider is the object that produces them. The Anthropic Python SDK lets each client choose its behaviour through the `open_telemetry` option of `Anthropic(...)`. The value is either a dict, with keys such as `tracer_provider`, `traces` and `conversation_id`, or `False`.

Suppose the service has a request handler, a prompt-tuning tool and a health check.

```python
from anthropic import Anthropic
from opentelemetry import trace
from opentelemetry.sdk.trace import TracerProvider

app_provider = TracerProvider()      # span processors omitted
tuning_provider = TracerProvider()
trace.set_tracer_provider(app_provider)

handler_client = Anthropic()
tuning_client = Anthropic(
    open_telemetry={"tracer_provider": tuning_provider, "traces": {"content_mode": "content"}}
)
health_client = Anthropic(open_telemetry=False)
```

**Request handler.** This client carries no tracing option. Once `trace.set_tracer_provider(app_provider)` has run, its `messages.create(...)` calls are traced. The registration must happen before the first call that should be traced, so it belongs in startup code.

**Prompt-tuning tool.** The team wants these spans handled by a provider of their own, so the client names one under `tracer_provider`. If that were the only requirement, `open_telemetry={"tracer_provider": tuning_provider}` would be enough. The team also wants content recorded in the spans, which is what `"content_mode": "content"` asks for. That key sits inside the nested `traces` dict.

**Health check.** Its frequent calls are of no interest in traces. Passing `False` in place of a dict turns spans off for this one client, while the handler and tuning clients continue to be traced.